**Claude Platform on AWS: what's the URL for listing review notices, and where does the region go?**

The AWS region is part of the hostname. For List Review Notices, the beta endpoint that lists Anthropic's compliance review notices to organizations, send a GET request to:

```
https://aws-external-anthropic.$AWS_REGION.api.aws/v1/compliance/review/notices
```

`$AWS_REGION` is a shell variable holding your AWS region, and it sits between `aws-external-anthropic.` and `.api.aws`. After the host comes `/v1/compliance/review/notices`, the same path that the direct `https://api.anthropic.com` host uses. The region value shows up a second time in the documented curl request, inside the signing option `--aws-sigv4 "aws:amz:$AWS_REGION:aws-external-anthropic"`, so setting the one variable fills in both places.